**Formatting differences when Claude for Android hands content to another app**

Claude for Android prepares content such as messages, emails and calendar events and passes it to another app on the phone, called the destination app. That app may format the content slightly differently than Claude displayed it. The user can always edit the content in the destination app before sending or saving it, so a difference in appearance can be corrected there.